**Swapping a tunnel's CA certificate without a gap**

The certificate authority certificate on a tunnel run by Tomás, an on-call site reliability engineer, is nearing its end. He wants to bring in a successor without a period in which nothing valid is in place, and he wonders how many he can have attached at once.

According to the documentation for the `anthropic_beta_tunnel_certificate` data source in the Anthropic Terraform provider (public beta), a tunnel holds at most two certificates that are not archived. The documented reason is the one Tomás cares about: with two allowed, one certificate can replace the other without a gap.

The limit is stated only for certificates that are not archived. Tomás can check a certificate's status through the data source's read-only `archived_at` attribute, which is null while the certificate is still in the trusted set. His outgoing and incoming certificates together fill both places, leaving no room for a third unarchived one.